The Token and Scope Troubleshooting guide of the Zoom plugin, a partner-built Claude plugin in Anthropic's knowledge-work-plugins repository, names three skills and sets their order. First comes **zoom-oauth**, used to understand which grant type is in use and why. Second is **zoom-rest-api**, which ties the failing endpoint to its required scopes and app type. Third, and optional, is **zoom-webhooks**, used to verify that webhook requests are being validated correctly.